**Q: I assumed Claude Code rereads `SKILL.md` on each turn. My skill says "Run the tests", and Claude did that in its first response, then stopped. What gives?**

The file isn't read again on later turns. Claude Code puts the skill's content into the conversation at the moment the skill is invoked, and that's the copy Claude works from afterwards.

For guidance that Claude should apply with judgment, phrase it so that it covers the entire task:

- Weaker: "Run the tests"
- Better: "Run the tests after every edit"

The second wording states when the instruction applies, so it reaches beyond the first response. If the rule must hold every time without exception, move it into a hook instead.